After any failure, a film festival's submissions tool automatically tells its agent to keep going. Usually the background file checks survive. Once, they ended.

In Claude Managed Agents (beta, header `managed-agents-2026-04-01`) with async tools, such checks are scripts. On the primary thread, the developer's next message ends scripts at only one kind of stop: an `exhausted` error (a `session.error` event whose `retry_status` has the type `exhausted`) from outside a model request. At a refusal, a `billing_error`, the tool use or compaction limit, or another `exhausted` error from a model request, the message leaves scripts open. At the budget it gets a 400 error.

The message ends scripts only if it comes before the thread goes idle, and a script that waits only on the developer stays open. Those conditions don't apply when the error comes as a thread starts to run again.